While writing integration tests for a Zoom Team Chat connector, Kenji reaches a case where he has a matter's ID. He needs to see which files belong to that matter and then fetch them, and he isn't sure whether that takes one call or two.

The Zoom Team Chat API has a separate operation for each step under its Legal Hold tag. The Team Chat reference in the partner-built Zoom plugin for Claude lists them:

```
GET /chat/legalhold/matters/{matterId}/files
GET /chat/legalhold/matters/{matterId}/files/download
```

The first lists the legal hold files for a given matter, with operation ID `listLegalHoldFiles`. The second downloads the legal hold files for a given matter, with operation ID `downloadLegalHoldFiles`. Both use `GET`, and both take `{matterId}` in the path. The only difference in the path is the `/download` segment at the end.